**Our vendor has a dozen subdomains, and on another host I only want Claude Tag touching certain URLs. Can host rules handle either case?**

Both are covered by a domain entry's match settings. A domain entry is a rule in a Claude Tag Bundle that allows or blocks Claude's requests to named hosts. For subdomains, use a wildcard host. To match only some paths, add path patterns, which appear as `path_patterns` in the entry's `match` object. Two cautions apply to paths. An entry that allows only some paths makes Agent Proxy, Claude Tag's network layer, refuse unmatched requests to that host. Blocking only part of a host is less dependable and can break some tools. The Claude Tag API is in beta for Claude Enterprise organizations only.